A frontend engineer wants interface changes actually exercised in a browser before Claude Code reports them complete. The Claude Code team's June 30, 2026 article on loops gives an example skill, written in a SKILL.md file, that requires this and forbids handing back partially verified work:

```
--- 
name: verify-frontend-change 
description: Verify any UI change end-to-end before declaring it done. 
--- 

# Verifying frontend changes 
Never report a UI change as complete based on a successful edit alone. Verify it the way a human reviewer would: 

1. Start the dev server and open the edited page in the browser. 

2. Interact with the change directly. For a new control (button, input, toggle): click it, confirm the expected state change, and screenshot before/after. 

3. Check the browser console: zero new errors or warnings. 

4. Use the Chrome Devtools MCP, run a performance trace and audit Core Web Vitals.

If any step fails, fix the issue and rerun from step 1 — do not hand back partially verified work.
```